**The key dialog in the Claude Console wants me to choose an account to link, and I can't find any field for the key's type. What does that choice actually change?**

That choice sets the type. **Linked account** specifies who a Developer API key acts as when it calls the Claude API, and each option produces a different kind of key:

- Selecting your own name, shown with **(you)** beside it, creates a personal key.
- Selecting a service account creates a service account key. Only organization admins can pick this option.
- Selecting **Not linked** creates a legacy workspace key, which you shouldn't use for new integrations.

For a key that acts as you, choose the entry marked **(you)**.